Outbound web identity federation is an AWS account setting that matters for Claude Platform on AWS. When it is off, every request can come back with `"Outbound web identity federation is disabled for your account"`. Turn it on with this command:

```bash
aws iam enable-outbound-web-identity-federation
```

The command needs to run one time for each AWS account, so each account that shows the message requires its own run.